**Plans changed. Our staging traffic goes to a Claude Platform workspace that has a customer-managed key, and we'd like it to stop retaining data. Where's the switch?**

That workspace no longer offers one. Once a customer-managed encryption key (CMEK) is attached to a Claude Platform workspace, data retention can't be turned off for it. CMEK encrypts stored data, so a key needs a workspace that retains data.

The way back takes two steps: create a new workspace that doesn't retain data, then move your staging traffic over to it. Don't attach a key to the new workspace, or the same restriction will apply there too.